**Top uses of generative AI in legal departments?**

Summarization ranked first at 83%, according to the 2026 FTI Consulting / Relativity General Counsel Report. Contract clause identification came second at 63%, and transcription was third at 53%. Those three were the top generative AI use cases that the research found inside legal departments. Anthropic quotes the ranking in the foreword of its guide "Claude for the legal industry", together with the same report's finding that 87% of general counsel reported generative AI use within their teams.